**Dropping the active server's OAuth login in the MCP Inspector web client**

To throw away the OAuth state of the Model Context Protocol server you are currently working with and disconnect from it in one step, open the Connection Info panel in the MCP Inspector web client and choose **Clear OAuth state and disconnect**. The action targets only the active server. Expect a confirmation prompt, and note that the grant is revoked as well while **Revoke tokens on clear** stays on for that server.